A nonprofit grant writer has heard that the Claude app can pick up ready-made workflows, but he cannot find where to switch them on. A coworker tried earlier and could not get one working.

What he is looking for is skills, the repeatable workflows that Claude can be taught. In the Claude apps, he browses the skills directory, a collection of partner-built skills at claude.com/connectors, and enables the ones he wants in Settings > Capabilities > Skills. There is one prerequisite, which is worth checking in the coworker's case: skills require Code Execution and File Creation to be enabled. The grant writer should confirm that first, then pick a skill from the directory. He can read its full contents in the preview before enabling it.